Breakpoint placement in a `max_tokens: 0` pre-warm request on the Claude API follows one rule: `cache_control` belongs on the last block shared with the real request, namely the system prompt or the tool definitions. It does not go on the placeholder user message. Top-level automatic caching is also wrong here, since it would key the cache to the placeholder. The placeholder itself can be any non-whitespace string, which is read during prefill but never answered.

```python
system=[{
    "type": "text",
    "text": SYSTEM_PROMPT,
    "cache_control": {"type": "ephemeral"},
}],
messages=[{"role": "user", "content": "warmup"}],
```